A product counsel at a software company is setting up AI governance help. Her company sells an AI feature to customers and also uses off-the-shelf AI tools internally, so when asked whether it builds AI or deploys it, she answers "both" and hopes to move on.

The cold-start-interview skill of the AI Governance plugin (ai-governance-legal), in Anthropic's claude-for-legal repository, does not let that answer close the question. This skill is the plugin's setup interview, and it tells Claude not to let users skip the builder/deployer question, since the plugin's skills work differently depending on the answer. A builder makes AI products, while a deployer puts AI tools to use. When a user says "both," Claude is instructed to get specific about which side creates the larger governance obligation right now. She would therefore be asked to name the side that weighs more today.